Several automated jobs at Kwame's manufacturing company send instructions to an agent, and he has been asking teams to prefix messages with their job name so he can tell who sent what.

When he reads a Claude Managed Agents session through the beta Stream Events endpoint on Amazon Bedrock, the event itself can tell him. Anthropic's example `user.message` event includes a `sent_by` object that identifies an AWS IAM role as the sender:

```json
"sent_by": {
  "arn": "arn:aws:iam::111122223333:role/ExampleRole",
  "role_id": "AROAEXAMPLEID",
  "type": "role_actor"
}
```

The `type` value `role_actor` marks the sender as a role. The `arn` field gives that role's ARN, and `role_id` gives its ID. For messages with this kind of sender, Kwame can read `sent_by.arn` or `sent_by.role_id` to see which role sent them.